`/client-letter [type]` is the command for routine client correspondence in the legal-clinic plugin (Claude for Law School Clinics) of Anthropic's claude-for-legal repository on GitHub. The skill behind it lives in `skills/client-letter/`. It covers appointment confirmations, document requests and brief "we filed it" updates, work that belonged to the `plain-language-letters` skill until that skill was deprecated and split in the plugin's v2 rebuild.

```
/client-letter [type]
```